**Limiting how long Claude Code waits for a plugin's language server to start**

By default, Claude Code keeps waiting for a plugin's language server until it replies to the initialize request, however long that takes. A plugin author who prefers a cutoff can supply one in milliseconds, as a positive integer, and Claude Code then stops any server that hasn't answered in time. A value of `10000`, for instance, gives the server 10 seconds. The optional field for this cutoff, set per server under `lspServers`, is `startupTimeout`:

```json
"startupTimeout": 10000
```